A graduate student wants Claude to work with her lab's notes through a Model Context Protocol (MCP) server. She has blocked out a whole afternoon, expecting pages of boilerplate before anything exists to attach tools to.

Version 1 of the MCP Python SDK needs one import and one line to create the server object, using its `FastMCP` class:

```python
from mcp.server.fastmcp import FastMCP

mcp = FastMCP("DocumentMCP", log_level="ERROR")
```

The first argument, here `"DocumentMCP"`, is the server's name, and `log_level` is set to `"ERROR"`. She then adds tools by decorating functions with `@mcp.tool`.

This import works on version 1 only. In version 2 the class is called `MCPServer`, so the `FastMCP` import fails there. In a project that she sets up herself, installing `"mcp[cli]<2"` keeps her on version 1.